The proxy's own cloud identity is one credential source for a Claude Tag self-hosted Agent Proxy, the proxy that serves Slack sessions running on runners inside your network. On AWS or Google Cloud, the proxy can sign requests or get tokens as that identity. It doesn't send the identity's credentials to Anthropic, with an exception for responses to the session: a service may repeat a token, or a call that uses the identity may return credentials.